`capabilities` is an object in the response of Get a Model (`GET /v1/models/{model_id}`), part of the Claude Models API. In the example response it has eleven keys: `async_tools`, `batch`, `citations`, `code_execution`, `context_management`, `effort`, `image_input`, `pdf_input`, `server_tools`, `structured_outputs` and `thinking`. Every key maps to an object that holds a `supported` boolean, as this entry shows:

```json
"pdf_input": {
  "supported": true
}
```